**How To Load an Existing Plant Profile into Claude for Manufacturing**

The `onboarding` skill of the Claude for Manufacturing plugin stores a plant's configuration as a Plant context memory block, commercial rates that the plant confirms included, and renders a config profile page from it. No connector is required. A user who already has a profile can supply it as a file whose content is a `## Plant context` block, with a request such as "save this as our plant setup." The skill gives Claude the following procedure.

1. **Find the current setup.** Working from the task's own folder, and never changing directory into the plugin, run:

   ```
   python3 -I <this skill's folder>/../../shared/scripts/plant_setup.py find
   ```

2. **Complete the `setup_page_first` step.**

3. **Read what is already saved.** Any existing profile is at `profile_path` and any rates are at `rates_path`. These are also where a reconfigure begins.

4. **Check the dropped file** by rendering it into a new folder:

   ```
   plant_setup.py render --profile <file> --out <a new folder>
   ```

   The render command refuses rate values and emails.

5. **Show the profile and its gaps** to the user.

6. **Wait for approval.** The profile is saved only after a yes that arrives in a later turn, and the save happens the same way as in Step 11 of onboarding, the step that writes the profile on approval and renders the config page.

7. **Keep questions narrow.** Claude asks only about what the dropped profile leaves out.